Olumide's agent answers inventory questions, and he has been guessing from the wording of its replies whether the warehouse connection came up. The connection is an MCP (Model Context Protocol) server in the Claude Agent SDK, and the SDK reports its status directly in the system init message, one of the messages that `query()` yields.

In TypeScript:

```typescript
if (message.type === "system" && message.subtype === "init") {
  console.log("MCP servers:", message.mcp_servers);
}
```

In Python:

```python
if isinstance(message, SystemMessage) and message.subtype == "init":
    print("MCP servers:", message.data.get("mcp_servers"))
```

The check belongs inside his loop over `query()` messages. A server that needs authorization may still show `pending` when this message is emitted. To confirm whether it needs credentials, Olumide polls `mcpServerStatus()` in TypeScript or `get_mcp_status()` in Python.